The `name` field in a Claude Code plugin's `plugin.json` manifest provides the namespace for the plugin's components, such as its skills, commands and agents, even when a marketplace entry lists the plugin under some other name. With the manifest below, components stay namespaced under `deploy-tools` although an entry might call the plugin `release-kit`. The differing entry name is used by `enabledPlugins` instead. Both rules apply regardless of the entry's `strict` field.

```json
{
  "name": "deploy-tools"
}
```